**`options.cwd` in `prewarm()`**

`options.cwd`, when passed to the TypeScript Agent SDK's `prewarm()` (alpha, v0.3.282 or later), sets the directory where the spare Claude Code process waits until it is claimed. Without it, the spare waits in a private temporary directory under your Claude Code config directory. If your `spawnClaudeCodeProcess` option runs Claude Code on another machine or in a container, give `prewarm()` an `options.cwd` that exists there, because the default temporary directory is created on your own machine.

```typescript
import { prewarm } from "@anthropic-ai/claude-agent-sdk";

const spare = await prewarm({ options: { cwd: "/path/to/project" } });
```